**Reusing session-level idle handling for threads**

Code that already parses `session.status_idle.stop_reason` in Claude Managed Agents (beta) can parse the thread-level equivalent, because both fields have the same shape. That matters in multiagent sessions, where an inactive subagent thread may be waiting for input or may be held at the session's shared budget with `stop_reason: budget_reached`, and only this field tells the cases apart. The thread-level event that delivers it, alongside `session_thread_id` and `agent_name`, is `session.thread_status_idle`.